Daniel, an epidemiologist, has three doubts about bringing AI into his analyses. He would prefer not to hand over his sensitive dataset. He distrusts a confident answer that he cannot verify. He also cannot tell whether a long job done without him came out right.

The stated outcomes of AI Fluency for Scientists (beta), a Claude Academy course for working life scientists, line up with those doubts. By the end, a learner can get help analyzing sensitive data without sharing the data itself. The learner can ask for answers that are open to checking, with the code, assumptions and sources shown. The learner can also hand off a whole workflow and test whether the result deserves trust. Daniel can take the course with no AI experience.